The `ant` CLI worker is a prebuilt worker for self-hosted sandboxes in Claude Managed Agents (beta), and it offers no way to register a custom tool implementation. Custom tools are those that your own code runs when the agent calls them. Because of this limit, serving them from a prebuilt worker requires the SDK worker instead of the CLI one.